**Q: Checking my memory: in Anthropic's comps-analysis skill, ROE and ROA both start from net income and differ only in what they divide by. Correct?**

Correct. The comps-analysis skill in Anthropic's financial-services repository, a guide for Claude to building comparable company analyses in a spreadsheet, gives these two return ratios:

```excel
ROE = Net Income / Shareholders' Equity
ROA = Net Income / Total Assets
```

ROE, return on equity, divides net income by shareholders' equity. ROA, return on assets, divides the same net income by total assets. The skill also names ROE among its optional industry-specific additions for financial services companies, to be included only if it is critical to the analysis.